After asking for a small code change in a chat thread, Olu, a mobile developer, has to leave for a meeting. He wants to know how he will follow progress and where he can check the result. In the Claude Code and Slack integration, which Anthropic launched in beta as a research preview on December 8, 2025, the Slack thread holds both. As the Claude Code session progresses, Claude posts status updates back to the thread. Once the session is complete, two links are there: one to the full session, where the changes can be reviewed, and a direct link to open a pull request. When Olu returns, he reads the updates, opens the full session to review what changed, and then uses the second link to open the pull request.